The dd-meeting-prep skill in Anthropic's anthropics/financial-services repository organizes diligence questions by priority and topic, and the structure changes with the type of meeting. A management presentation gets six topic groups, in this order: Business Overview, which is marked as a warm-up, followed by Revenue & Growth, Competitive Positioning, Operations & Team, Financial Deep-Dive and Forward Look. Expert network calls and customer reference calls have their own separate question sets.